**New memory folder is empty. Quickest way to fill it?**

*Claude Fable 5, lots of earlier sessions available.*

Have the model mine that history. Claude Fable 5 performs particularly well when it can record lessons from previous runs and consult them, and it can build the starting set by reviewing your past sessions. Substitute your notes location, which can be as simple as a Markdown file, for `[X]`:

```text
Reflect on the previous sessions we've had together. Use subagents to identify core themes and lessons, and store them in [X]. Make sure you know to reference [X] for future use.
```

The prompt does three jobs. It delegates the search for themes and lessons to subagents (helper agents that take on subtasks), it names where the results go, and it tells the model to look there in future work.